**`!unmute` after a thumbs-down in Claude Tag**

```text
@Claude !unmute
```

Sent inside a Slack thread that was muted when someone selected the thumbs-down button on a reply, this Claude Tag command brings Claude back to the thread. It isn't the only route: an @-mention of Claude in that thread carrying your next request also ends the mute. When the rated reply was wrong and you want it fixed, @-mention Claude in the thread and explain the mistake. That single message asks for the correction and unmutes the thread.